**Replacing a crude trimming script**

To stop long chats from outgrowing the context window, a wedding-planning app deletes its oldest twenty messages, and couples notice when the venue decision is forgotten. The developer wants a summary instead, without making anyone wait for it.

Background compaction does this on Claude Platform: Claude writes a summary in a separate request while the conversation carries on, and the app swaps it in afterward. It is a Messages API feature in beta, limited to select models (Claude Opus 5.6 on the Claude API is one), and the beta header `compact-2026-09-04` is required. With the Python SDK and a `ThreadPoolExecutor`:

```python
sent = len(history)
pending = executor.submit(
    client.beta.messages.create,
    model="claude-opus-5-6",
    max_tokens=16000,
    betas=["compact-2026-09-04"],
    messages=history.copy(),
    compaction={"type": "summarize"},
)
```

When the response has `stop_reason` `"compaction"`, its message replaces the first `sent` messages. The summary call counts against rate limits like any other request.